`agent_id` and `agent_type` are common input fields in the JSON that Claude Code passes to a hook handler, and a hook reads them to identify which subagent it is dealing with. This matters because hooks from settings files, managed policy settings, and plugins also run on a subagent's tool events, such as `PreToolUse` and `PostToolUse`. Claude Code cloud sessions run hooks too, but they don't read your local `~/.claude/settings.json`.